Duplicate track entries survived a cleanup of a music-licensing catalogue three weeks ago, and that session is now archived. A teammate proposes launching the identical task again and asking the agent for its steps afterwards, reasoning that the same input gives the same plan.

That shows the wrong thing. With dynamic workflows on Claude Managed Agents (beta), the agent writes a workflow when it starts a run, and a new run has a new workflow. Whatever the agent prints after a repeat describes the repeat, so redoing the work is never a way to see the earlier workflow.

The old run has to be studied through its events and threads: phase names and descriptions in `workflow_run.created`, each thread's first `agent.thread_message_received`, and the `system` of any agent that the workflow defined. A fix built on them should be labelled an inference from events and threads.